A vice president of engineering has to explain to her board what an AI coding tool changes. Her engineers could already do the work, so "new capabilities" feels like the wrong claim, and she wants a manager's more accurate description.

Zoe Lapomme, Engineering Manager at Bubble, gave one in the Claude customer case study on that no-code app development platform. Speaking about Claude Code, which the majority of Bubble's engineers use, she said: "It's less about things we couldn't do and more about things that weren't worth attempting before. The effort-to-reward ratio has shifted significantly." In her view, the change lies in which projects justify their effort. The case study frames it the same way, saying Claude Code changed how Bubble's engineering team thinks about what's worth building.